A bookkeeping app for freelancers wants customers to keep paying for Claude without pasting a secret into a settings form. What changes in the back end?

Linked billing in Claude Platform OAuth (beta; it might not be suitable for production use) replaces the customer's API key. First, link the customer and store their `connection_id`, the ID of the record that ties their Claude organization to their user profile in your organization. Next, send their requests as your operator service account, with `bill_to: "user_profile"` set in `billing_policy`. Finally, delete the stored key and tell the customer.

On the Claude Console's User profiles page, those requests add to the profile's **Requests** and nothing to **Your spend**. They run under your rate limits and data terms, and you pay for Message Batches, Claude Managed Agents and billable code execution.